alteryx-asset-discovery is one of the skills in the Alteryx plugin for Claude. It finds and verifies existing Alteryx assets and datasets before a solution is designed or built. The plugin's marketplace listing says to use it when a request depends on knowing what already exists, for example when locating workflows, macros or data.